**Q: I write coding agents for a living. In Anthropic's picture of context management, what gets thrown out and what gets kept when an agent works on a big repo?**

Old file reads and test results get cleared, while debugging insights and architectural decisions are preserved. Anthropic laid out this split in the coding use case of its September 29, 2025 announcement for the Claude Developer Platform.

The clearing is done by context editing, which automatically removes stale tool calls and results from the context window as token limits approach. The preserving is done by the memory tool, which lets Claude keep information in files outside the window. Anthropic said the combination enables agents to work on large codebases without losing progress.